Lucía manages vendor accounts for a game studio that already pays Anthropic directly for its Claude Platform organization. The developers want to adopt a third-party coding agent, and she would prefer that the Claude usage inside it arrive on Anthropic's bill.

The agent they chose, Kilo by Anaconda, supports linked billing, a feature that is in beta. The condition is that Anthropic bills the customer's Claude Platform organization directly, which is true for Lucía's studio. The studio can link that organization in Kilo by Anaconda, and Anthropic then bills it for the Claude usage that happens there. Linking covers Claude usage; any subscription that Kilo by Anaconda charges is billed separately.